Compare two remarks a developer might receive about the test cases used to score a Claude prompt. The first says "some labels may be stale" and gives nowhere to start. The second says "Case 14's expected answer looks stale - the library changed its default in v3" and identifies exactly what to open and check. Naming the case ID, transcript line, function or file is the difference between them, and only a remark with such specific evidence counts as an actionable eval audit finding.